# Five mistaken beliefs about customer-owned storage on Google Cloud

Customer-owned storage in Enterprise Frontier Safeguards (beta) keeps a workspace's Sealed Safety Data in a bucket in your own cloud account. Each belief below concerns the Google Cloud Storage setup.

**"Registering through the Admin API creates my bucket."** Nothing appears in Google Cloud at registration. You get an External Storage, which is Anthropic's record of the bucket and which the Claude Console labels a storage destination. With that record, the Console can fill in the Terraform commands that do the building.

**"The project ID identifies my project, so it works in `provider_config`."** Anthropic refuses it there. Alongside `type` set to `gcp`, the `project_number` field takes the project's number, written as a string.

**"`storage_already_registered` means I need a different bucket."** The code says that your own organization registered this bucket earlier. Look up its External Storage with `GET /v1/organizations/external_storage` and use the `id` you find.

**"A first Terraform plan with nothing to destroy is safe to approve."** All three counts matter. Type `yes` only for `Plan: 42 to add, 0 to change, 0 to destroy.` For anything else, type `no`, download the Terraform file again over the old copy, and repeat `terraform init` and `terraform apply`. If the plan still doesn't match, contact your Anthropic account team.

**"It's my bucket, so I can reorganize its contents."** Leave the folder named after your Anthropic organization ID alone: no edits, moves, deletions or additions. The one exception is your team's response files, which belong under `review-responses/` in that folder.